**Timeline: a DPA from signature to deletion, per Anthropic's compliance-check skill**

The compliance-check skill in the legal plugin of Anthropic's knowledge-work-plugins repository includes a checklist for reviewing a Data Processing Agreement (DPA) between a controller and the processor that handles personal data on its instructions. Arranged by the stage at which they matter, several items read as follows. The skill assists with legal workflows but does not provide legal advice.

**Before signing.** The DPA's liability provisions should align with the main services agreement, or at least not conflict with it, and the DPA term should align with that agreement too. Specific security standards or certifications, such as SOC 2 or ISO 27001, should be required, and insurance coverage should be adequate. Processing locations should be specified and acceptable. Without them data could be processed anywhere, so the skill's standard position is to require disclosure.

**During the term.** The controller should be able to conduct audits and inspections, or accept third-party audit reports. If the DPA grants no audit rights, or grants them only via such reports, compliance cannot be verified. The skill's answer is to accept SOC 2 Type II plus a right to audit upon cause.

**When a breach occurs.** The processor notifies the controller without undue delay, ideally within 24-48 hours, so that the controller can meet the 72-hour regulatory deadline. A contractual window longer than 72 hours may prevent timely regulatory notification, and the standard position is 24-48 hours.

**At termination.** The processor deletes or returns all personal data, as the controller chooses, and deletes existing copies unless legal retention is required. An unspecified timeline risks indefinite retention, so the skill requires deletion within 30-90 days of termination.